**Minimum config for `anthropic_beta_claude_tag_bundle_targets`?**

Set one argument, `bundle_id`. It is the only required argument of this data source in the Anthropic Terraform provider (`anthropics/anthropic`, public beta). It is a String that holds the Bundle's identifier, and that identifier starts with `capp_`. The two other arguments, `betas` and `max_items`, are optional, and `items` is read-only output listing the Bundle Targets, meaning the Slack channels or workspaces the Bundle is attached to. The prefix helps tell identifiers apart: `capp_` marks the Bundle you pass in, while `btgt_` marks the Bundle Target identifiers returned in `items`.